A page that arrives but never finishes loading, and a server that overloads itself with requests, were two cases that Claude Desktop started to report accurately in v1.18286.0, dated 2026-07-02. Users also got Back, Forward and Reload/Stop controls like a browser's, plus a way to close other preview tabs. These changes, along with the connection and loading status reports, were made to the live preview in the Code tab.